Can a failed request leave Claude's Slack configuration half changed? It cannot. Take a workspace update that includes `enabled`, `instructions` and `guest_policy`. Should any one of the three be rejected, the remaining two are not saved either, and a channel update is treated the same way. This all-or-nothing handling is part of the Claude Tag API (beta, for Claude Enterprise organizations only).